List Federation Rule Workspaces in the Claude API returns explicit per-workspace enablements of a federation rule and nothing beyond them. Two kinds of rule need a different check: rules with `applies_to_all_workspaces`, and rules with a legacy single `workspace_id`. For these, read the `applies_to_all_workspaces` or `workspace_id` field on the federation rule itself, because the list from this endpoint does not cover them.